During testing of a pharmacy-supply agent, a click in the desktop stock program failed. The log showed the later desktop calls of that turn skipped, while the price lookups on a distributor's website went ahead. The developer suspected a bug.

This is how the tool runner behaves when the browser and computer toolsets (beta, Python and TypeScript SDKs) are both in `tools`. The tool runner is the SDK's agentic loop. After a failed call it skips only the turn's later calls to the same toolset, so a `computer` failure doesn't skip the turn's `browser` calls.

If the team replaces the runner with its own loop, it has to reproduce this. In each turn, keep a separate record of failed calls for each toolset, and answer a skipped call with the text belonging to that call's toolset.